**Q: Is it redundant to ask for concise output twice in one system prompt? I was taught never to repeat instructions. Model is Claude Opus 5.**

In a long system prompt, repeating it is the recommended pattern for Claude Opus 5. Keep your main conciseness instruction, the one that spells out how focused and brief responses should be, and pair it with a short reminder placed near the end of the prompt. The reminder can be a single line inside a tag:

```text
<tone_preference>
Keep outputs reasonably concise.
</tone_preference>
```

The reminder supplements the full instruction and does not replace it. This pairing is meant for long system prompts, and it addresses the fact that Claude Opus 5 writes longer user-facing responses by default than earlier Opus models.